Claude Code, the Skills API and claude.ai settings are three entry points for the same kind of thing. In Claude Code it is created, through the Skills API it is uploaded, and in claude.ai settings it is added. What goes in is a package of domain expertise or organizational knowledge, for example a lab's procedure for writing up experiments. Within Claude's Agent Skills feature, these self-authored packages are called custom Skills.